Amara runs identity systems for a manufacturer whose developers reach Google Cloud with their company login. A colleague asks her to trace, hop by hop, how a terminal coding session turns that login into Google Cloud access.

In Claude Code 2.1.345 and later, under an Enterprise Admin Console connection, in-app Workforce Identity sign-in involves two destinations:

1. **The organization's identity provider.** Claude Code sends it the authorization code and the refresh token of the sign-in. The identity provider returns an ID token.
2. **Google, at `sts.googleapis.com`.** Claude Code sends that ID token, the **Workforce Identity audience**, and the **Workforce Identity billing project**. If the billing project field is empty, it sends the **GCP project ID** in its place. Google returns a Google Cloud access token.

That access token then signs the session's model requests.